**Q: Claude Code built me a nice HTML page. Can it put that online so my colleagues can click around in it?**

Yes, with the `Artifact` tool, which publishes an HTML file to claude.ai as an artifact: a private, interactive page. You need a Pro, Max, Ultra, Team, or Enterprise plan, and you must be authenticated with `/login`. The page is private, and you can share it in two ways. One is a public link. The other, on Team and Enterprise plans, is sharing inside your organization, which suits colleagues. On those Team and Enterprise plans, public sharing requires an Owner to enable it, so check with an Owner if you want a public link there.